Dana's chat assistant for network technicians tries `claude-haiku-5-5` first and resends to `claude-sonnet-5-5` when the first model declines. Her code forgets the outcome, though, so the user's follow-up message always starts over at the top of the list.

With a hand-written refusal retry on the Claude API, the conversation should stay on whichever model answered. The response names that model in `response.model`. Dana saves the value with the conversation record and passes it as `model` on later turns. In the Python SDK, where `conversation` is her own dictionary:

```python
conversation["model"] = response.model

# On a later turn
response = client.messages.create(
    model=conversation["model"],
    max_tokens=1024,
    messages=conversation["messages"],
)
```

If Claude Sonnet 5.5 took over after a `stop_reason: "refusal"` from Claude Haiku 5.5, the rest of that chat now goes to Claude Sonnet 5.5.